**A colleague mentioned an analytics connector for org owners in Claude Desktop, but I can't get it to work on our Claude for Government setup. I thought it came enabled?**

It doesn't. The **Organization Analytics connector** setting is off by default in Claude for Government, and while it's off, requests to the connector are refused. To change that, turn the setting on under the Admin Console category of the admin portal's **Config** page. Once it's on, the Organization Analytics connector becomes available to organization owners in Claude Desktop.

Don't confuse it with **Analytics API**, a separate setting in the same category that governs whether an organization's keys can use the Analytics API.